**Briefing for Supervising Professors: What Shapes the Questions and the Ending of a client-intake Run**

This briefing covers two parts of the client-intake skill in the legal-clinic plugin, which is part of Anthropic's claude-for-legal repository. The skill is invoked with:

```
/legal-clinic:client-intake
```

**Where the questions come from.** Each practice area asks different intake questions, so the skill keeps practice-area-specific question sets in separate files, one per area:

```
references/intake-templates/[area].md
```

The plugin's setup, called cold-start, fills these files from the professor's own intake form or forms. A professor who supplies forms therefore has those forms turned into the question sets. When no form is provided, the skill falls back on its own default question sets.

**How the output ends.** The skill directs Claude to close with a next-steps decision tree, a short set of options for what to do with the intake. The tree is defined in the `## Outputs` section of the plugin's CLAUDE.md file. It has five default branches:

1. Draft the X
2. Escalate
3. Get more facts
4. Watch and wait
5. Something else

The defaults are "a starting point, not a lock-in." Claude is instructed to customize the options so that they fit what the skill has just produced, rather than repeating the five branches unchanged.

**Who chooses.** Claude presents the tree and does not select a branch. The skill states the rule in one line: "The tree is the output; the lawyer picks."